The DeepEval plugin in the Claude marketplace includes three skills, named `deepeval`, `deepeval-otel` and `deepeval-tracing`. The first carries the DeepEval evaluation workflow for AI agents and LLM applications. The second exports raw OpenTelemetry traces from an AI application to Confident AI's Observatory. The third instruments an application with DeepEval's native tracing so that its behavior is visible in Confident AI.